A research assistant proofreading a funding slide finds a deal that shows the day it was made public and only a dash where its closing day belongs. He wonders whether this is a mistake. Under the funding-digest skill in the S&P Global plugin, it is the prescribed format. The skill states "Dates are required": the announcement date and the close date must always appear in the final slide's deal table. The announcement date is when the round was publicly announced, and the close date is when it officially closed. If only one of the two is available, Claude is told to show that date and mark the other as "—". The dash in the assistant's table means that the close date was not available.